**Later in the task: stuck, switching or finished**

Midway through a coding job, an executor model may hit repeating errors, see results that don't fit, fail to converge or think about trying a different approach. Each is a reason to ask a stronger model. So is believing the job is done, with a precaution: make the deliverable durable beforehand by writing, saving or committing it, since the review takes time and unwritten work disappears if the session ends. Anthropic's suggested timing block for the Claude API's beta advisor tool (`advisor_20260301`) names these triggers.